Descript built its video editing agent, Underlord, on a thesis: a generalized agent with broad context and low-level tools would let the company ride improvements in frontier model intelligence. The upgrade from Claude Opus 4.5 to Claude Opus 4.6 supported that bet. Quality metrics improved across the board on Descript's offline evals, and the team made no changes to the agent harness, the system around the model that runs it as an agent.